Five numbered steps can give Claude an overview of how to fill a PDF form: analyze the form, create a field mapping, validate the mapping, fill the form and verify the output. Each step carries its script or file in parentheses. Four of them run a script (`analyze_form.py`, `validate_fields.py`, `fill_form.py` and `verify_output.py`), while the second edits a file:

```markdown
2. Create field mapping (edit fields.json)
```

This list is the example of a sequential workflow overview for a SKILL.md given in `workflows.md`, the skill-creator skill's workflow patterns reference in Anthropic's anthropics/financial-services repository.